**Settling an argument at a moving company**

Three engineers at a moving company agree that Claude should price a move by scripting its truck, crew and distance lookups. They disagree about where the script should run.

This technique is programmatic tool calling: Claude writes code that calls your tools. The choice goes in order. First ask whether Anthropic-managed execution fits. It does when you are on a supported platform and model, such as Claude Sonnet 5.6 through the Messages API on the Claude API, and have no need to run your own execution environment. It requires the code execution tool, version `code_execution_20260120` or later.

Only if the managed offering doesn't fit do the self-hosted options apply. Pick self-managed sandboxed execution when security is critical. Pick client-side direct execution when the application can safely run arbitrary code and the smallest implementation is the goal.